Late on a shift, Tomasz at a scheduling-software company reads a message from a user who believes she has found a vulnerability in the product. He has no findings yet but must reply. Anthropic's customer-support plugin covers this case in its `/ticket-triage` skill, which provides a security initial-response template:

```
Thank you for flagging this — we take security concerns
seriously and are reviewing this immediately.

I've escalated this to our security team for investigation.
We'll follow up with you within [timeframe] with our findings.

[If action is needed: "In the meantime, we recommend
[protective action]."]
```

The template thanks the customer, says the concern is being reviewed immediately, confirms escalation to the security team, and promises findings within a stated timeframe. The last part is conditional: Tomasz recommends an interim protective action only if action is needed, and otherwise leaves that line out.